A long-haul truck driver named Tunde often unloads at depots where the dock staff speak languages he doesn't know. He carries an Android phone, pays for Claude on the Pro plan, and wonders whether he can have a spoken exchange translated on the device he already has.

According to Anthropic's Claude changelog entry of December 17, 2026, his setup qualifies for live translation, the feature in which Claude translates out loud between a user and someone who speaks another language. Live translation is in beta on both iPhone and Android. The plans it covers are Pro, Max, and Ultra, so Tunde's Pro subscription is among them. As for languages, the beta works in all 50 voice mode languages, so what Tunde needs to check is whether the language spoken at a given depot is one of those 50.